Amara is a solo developer planning a database migration with Claude Code. On the older version she runs, she has been re-explaining context whenever a follow-up question goes to a helper agent, and she wonders whether every helper must use a model fixed in advance.

Claude Code 2.0.28, released October 27, 2025, changed how subagents, the helper agents that Claude delegates work to, are handled. It introduced a new Plan subagent for plan mode, which suits the planning stage of her migration. It let Claude choose to resume subagents, so going back to an earlier subagent became an option. It also let Claude dynamically choose the model its subagents use.

Resuming and model selection were both described as choices Claude makes. Amara's step is to check `claude --version`, update to 2.0.28 or later, and work through the migration in plan mode.